**Deep learning for single-cell integration and batch correction**

Integration, batch correction, label transfer and multi-modal analysis of single-cell omics data can be approached with deep learning models. The set covered in Anthropic's Bio-Research plugin is scVI, scANVI, totalVI, PeakVI, MultiVI, DestVI, veloVI and sysVI. The plugin provides them through its scvi-tools skill, which it describes as a "Deep learning toolkit for single-cell omics."